**Added `modelPicker` to our repo's `.claude/settings.json`. Nothing happens. Why?**

Claude Code ignores `modelPicker` in project settings and in project local settings (`.claude/settings.local.json`). It reads the key from three sources only: managed settings deployed by your organization, JSON passed with the `--settings` flag, and user settings in `~/.claude/settings.json`.

The key holds one ordered list of rows plus a replace flag, and rows from two sources are never merged. Whichever of those three sources ranks highest and defines the key supplies the whole value: managed settings first, then `--settings`, then user settings. Move the key to one of those places, and check your version too, because `modelPicker` requires Claude Code v2.1.242 or later.